**sec-default: when the Cowork default ends**

`sec-default`, Claude Code's built-in security mod, is seated by default in a Cowork cloud session that asks its organization for its managed settings. That default ends once all of these hold:

- Anthropic's settings route has answered that nothing is set.
- The server has named a Free, Pro or Max plan for the launch's login.
- That login's organization is the one the host launched the session for.
- The host's plan variable agrees or is absent.

It is then known that nothing seats the mod, as in the terminal. A policy served later brings it back.